Stopping the worst kinds of problems is the reason Block chooses measures such as a network allow list over a deny list. Bradley Axen, who leads AI capabilities at the company, offered that choice as an example when he spoke with Anthropic in October 2026 about safeguards for frontier models. The broader principle, which he called a big part of Block's security story, is building systems that are secure by default.